The Builder stage schedule at Code with Claude: Extended Tokyo (11 June 2026) included "What happens when domain experts can finally build," by Jason Tangen of the University of Queensland. Yuta Hayashi of Determinant, Inc. was listed with "How to integrate Claude into your daily life," set for 11:30 – 12:00 and presented in Japanese. The stage also listed "Same model, three different worlds: Japan, India, Australia."